When you know the ID of a Managed Agents session and the ID of one of its execution threads, and you want to read that one thread, send a GET request to `/v1/sessions/{session_id}/threads/{thread_id}`. Fill in the session's ID first and the thread's ID second. The Claude API calls this operation Get Session Thread, and it belongs to the beta part of the API.